It is only Tuesday morning, and Ingrid's data team has spent a small fraction of its weekly allowance. Still, after an intense few hours of work, Claude starts refusing their requests. Ingrid cannot square this with the generous weekly figure she was given.

Claude for Government lets a tenant administrator set two spend caps on an organization: a **5-hour cap** and a **7-day cap**, each limiting spending from the billing account on self-managed seat tiers. Both apply at the same time. Usage is refused once either cap is reached, and it stays refused until that window resets. Ingrid's team probably reached the 5-hour cap while still far below the 7-day cap. They can wait for the 5-hour window to reset, or a tenant administrator can raise or clear that cap on the Billing page.